**The same date, written two ways, in a compaction request**

A request for the Claude API to summarize a conversation at a token threshold contains the date January 12, 2026 twice. In the `betas` list it is hyphenated, as `compact-2026-01-12`. Inside `context_management.edits` it is run together after an underscore, as the edit type `compact_20260112`. That edit fires on an `input_tokens` trigger with a floor of 50,000 tokens. The feature is server-side compaction, and it also offers custom `instructions` and `pause_after_compaction`.